Hana, a freelance illustrator, linked Claude to her studio's project tool through a server address that a developer friend hosts. She now hopes Claude will send a finished PDF into that tool and save a client's reference images out of it.

The capability she is picturing is called file transfers, a beta feature that sends files to connected apps and saves files from them. Her link, though, is a custom connector, which connects Claude to a remote MCP (Model Context Protocol) server. Claude can't use file transfers with custom connectors. The connector still lets Claude access the project tool and act in it, but Hana shouldn't plan her workflow around file transfers through that connection, in either direction.